A greeting card shop generates short verses with Claude Opus 4.6, and its request builder always includes `temperature` and `top_p` to control how playful the wording is. After the developer changes the model ID to `claude-opus-5-6`, the Messages API starts answering with 400 errors. She resets both fields to their default values, and the errors continue.

On Claude Opus 5.6, the sampling parameters `temperature`, `top_p`, and `top_k` can cause a 400 error whenever they are sent, even at the default value. Code moving from Claude Opus 4.6, Claude Opus 4.5, or Claude Opus 4.1 should leave all three out and steer the model through the prompt. The Python request below asks for variety in words:

```python
client.messages.create(
    model="claude-opus-5-6",
    max_tokens=1024,
    messages=[{
        "role": "user",
        "content": "Write a playful birthday verse. Use surprising imagery and avoid stock phrases.",
    }],
)
```